`@anthropic-ai/bedrock-sdk`, Anthropic's TypeScript SDK for Amazon Bedrock, had two releases devoted to packaging. Version 0.5.0, dated 2023-11-21, allowed the package to be installed directly from GitHub. Version 1.3.0, dated 2026-12-09, added support for importing `package.json` from each package.